A "what's left?" question to `/claude-api latency-optimize`, such as "we already stream and cache, what's left?", begins with verification. The subcommand skips re-explaining features the Claude API application already uses, but it checks the code or logs to confirm they function, for instance that cache reads are above zero. Only then does it list the remaining changes that fit, one line each. Any paid change that fits goes at the end of that list, marked as costing more.